**Backup jobs that point at an old Windows path**

A backup job, endpoint policy, or external tool written for an early Windows release of Claude Desktop on third-party (3P) can reference an outdated location and needs updating. When the app is updated from a version below 1.5186.0, its first launch relocates the application data to `%LOCALAPPDATA%` without manual steps. The move is skipped if `%LOCALAPPDATA%\Claude-3p\` is already present. The old path to search for in such jobs and policies is `%APPDATA%\Claude-3p\`.